# A pairing session on web fetch options

Priya and Tom are adding the web fetch tool, which retrieves webpages and PDFs, to a Messages API app that runs on `claude-opus-5-6`.

**Tom:** Our users often type "check Acme's pricing page" with no link. Is web fetch enough?

**Priya:** Not alone. The model fetches when a URL is in the conversation or in an earlier tool result. For a page that's only named, like an article, README, pricing page or documentation section, we also enable the web search tool so it can find the page first.

**Tom:** What can I configure on `web_fetch_20250910`?

**Priya:** Six optional fields beyond `type` and `name`: `max_uses`, `allowed_domains`, `blocked_domains`, `url_sources`, `citations` and `max_content_tokens`. Using `allowed_domains` rules out `blocked_domains` in the same definition. Here's my draft:

```json
{
  "type": "web_fetch_20250910",
  "name": "web_fetch",
  "max_uses": 10,
  "citations": { "enabled": true },
  "max_content_tokens": 100000
}
```

**Tom:** So that `citations` object is how we get citations?

**Priya:** Yes. They're optional, and `"enabled": true` switches them on for fetched content. The last line sets the maximum content length in tokens.

**Tom:** What do we see on an eleventh fetch in a turn?

**Priya:** That depends on where the call comes from. A direct call gets a `web_fetch_tool_result` that is an error with code `max_uses_exceeded`. If the extra calls come from code execution, the code execution run ends with an error, so our handling needs to cover both.

**Tom:** Does ten always hold for the full turn?

**Priya:** Not if we resume with a resumption token from the Resumable Messages beta. Then it's ten per request. And if we move to Claude Managed Agents, its web fetch comes without `max_uses`, `citations` or `cache_control`.